Farah signed up for Claude Console last night to try Claude Code with an API key and hasn't paid for anything yet. Asking for quicker responses, she sees: "Fast mode unavailable during evaluation. Please purchase credits."

A friend on a subscription tells her to switch on usage credits, but that advice doesn't fit her account. Claude Console accounts don't use usage credits. For fast mode, the `/fast` setting that lowers latency on supported models at a higher price, a Console organization pays per token along with the rest of its API usage, and it must be a paid organization.

Farah is on the Console's free Evaluation plan, which is why the message appears. She clears it by purchasing credits in her Console billing settings. Using fast mode with Fable 5.2 or Opus 5.5 also depends on her organization's usage tier.